**Does the chart's environment key renew itself?**

Left alone, the environment key that the Helm charts created for self-hosted Claude Managed Agents reaches the end of its 365 days without being replaced. A new key is written to the Secret under exactly one condition: someone or something runs an upgrade of the server chart while the existing key has 60 days or less to go. An install that skips upgrades during that whole period gets no new key. The trigger is `helm upgrade` on the `cma-server` chart, and nothing else renews the key.